**Q: Checking my understanding of streaming in the Chat SDK × Managed Agents quickstart: the streamed fragments are only a preview, and the complete message is what counts?**

Correct. The quickstart treats the buffered `agent.message` event, the complete message that follows the fragments, as the truth. Previews (the `event_delta` text streamed while the model writes) are best-effort, never persisted, and always a verbatim prefix of the final text. Reconciling is therefore short: send whatever part of the final text hasn't gone out yet, then end.

```ts
final.slice(sent.length)
```

One case needs separate handling. If the model request behind a preview errors, its buffered event never arrives, and the preview is closed by `span.model_request_end` instead.